An accountant with a free weekend opens a GitHub course on writing prompts for Claude. She is tempted to jump straight to the part about finance and asks whether the order matters.

In Anthropic's Prompt Engineering Interactive Tutorial, it does. The README says learners are intended to "work through the course in chapter order." The course has 9 chapters, each made of a lesson and a set of exercises, and they are grouped as Beginner, Intermediate and Advanced. An appendix of even more advanced methods follows them. The starting point is named exactly:

```
01_Basic Prompt Structure
```

The financial services exercise she wants is in Chapter 9, at the end. Before spending the weekend on it, she should read the notice in `anthropics/prompt-eng-interactive-tutorial`: the tutorial is no longer maintained and was written for models that have been retired.